**Exact request body for a Linked billing refresh?**

*Hand-rolling it. Which host and fields?*

POST JSON to `https://auth.claude.com/v1/oauth/token`. No SDK covers `auth.claude.com`, so plain HTTP is the way in the Claude Platform OAuth beta. `client_id` and the client assertion form your app's client authentication; the assertion is a JWT from your identity provider for the app's **Expected audience**. In Python:

```python
import httpx2  # comes with the Anthropic SDK

response = httpx2.post(
    "https://auth.claude.com/v1/oauth/token",
    json={
        "grant_type": "refresh_token",
        "refresh_token": refresh_token,
        "client_id": "clid_01ABcDeFgHiJkLmNoPqRsTuV",
        "client_assertion_type": "urn:ietf:params:oauth:client-assertion-type:jwt-bearer",
        "client_assertion": client_assertion,
    },
    timeout=10,
)
```

Substitute your own `client_id`. This snippet has no failure handling, and automatic retries must stay off for this call.